Where the value `thinking-binding-controls-2026-08-01` goes depends on the route to Claude: the `anthropic_beta` field of the body for Bedrock InvokeModel, and the `anthropic-beta` HTTP header for Vertex AI and for Claude in Amazon Bedrock. The identical name is used on the Claude API and Claude Platform on AWS. This beta enables `thinking.block_binding` together with `input_transformations`, jointly called thinking block-binding controls. Whether Microsoft Foundry supports them has not been confirmed.